Every night, a bakery chain's restocking agent works through a long prompt, calls the chain's own inventory tools and returns JSON for the ordering system. It runs on Claude Haiku 4.5, and the developer is preparing a trial of Claude Haiku 5.5. He needs to know where the old prompt may need changes.

"Prompting Claude Haiku 5.5" describes the differences from Claude Haiku 4.5 in eight areas: effort levels, search, JSON output with your own tools, early stopping in long agent prompts, verification on coding tasks, mid-turn user messages, system prompt adherence in chatbots, and safeguard refusals.

Two topics match the restocking agent closely. JSON output with your own tools applies to the ordering payload, and early stopping in long agent prompts applies to the nightly run through every shop. He reads the Haiku 5.5 guide first, then the general techniques in "Prompting best practices".